A freelance web developer already pays for a tool that puts promotional windows on his clients' sites, and he is wary of any design helper that would force him to switch platforms. Before trying Popups Design & Copy - Automations.app, a plugin in the Claude marketplace that produces popup design, copy and mobile-ready HTML previews from a website URL and brand kit, he wants to know where its work can go. The listing gives two routes. The result can be used with the user's own popup builder, which covers his current setup. It can also be prepared for Poptin, and the listing marks that step as optional. He can therefore keep the builder he has for most clients and request the Poptin preparation only for a client who works in Poptin.